**Silent failure in Canva autofill: why the canva-creator skill distrusts `status: success`**

The canva-creator skill, part of Anthropic's small-business plugin in the knowledge-work-plugins repository, produces social designs through Canva autofill. Autofill takes a template and fills its fields, such as a headline or a product photo, with supplied values. An image field refers to an uploaded picture by its `asset_id`.

The skill's gotchas file describes two ways autofill goes wrong without reporting a problem. In the first, a field value is missing or the referenced `asset_id` doesn't exist. Canva then renders empty placeholders, and a professional-looking template ends up with blank white rectangles where the product photo and headline belong. In the second, an image field receives an empty string, a file path, a URL, or a stale or invalid `asset_id`. Canva raises no error here either. It draws the template's default placeholder graphic, for example a generic landscape with clouds and hills, so the design appears finished while its hero image is stock art.

Because of this, the following check is marked as bad practice:

```
Job status: success ✓
result.design.id: present ✓
→ Present to owner
```

In the file's example, the owner opens the carousel and finds stock landscape graphics in 3 of 4 designs. The skill instead tells Claude to export each finished design to a permanent PNG through `POST /exports` or the `export-design` MCP tool, and then look at it. A PNG passes only if it holds real assets, with no default landscape, gray rectangles or lorem-ipsum text. The owner sees a design only after it passes this visual check.